**Getting through more rounds in the same time**

Developers who want eval hill-climbing on a Claude-powered app to turn over faster should look at the duration of each pass, because that is what gates the cadence of change, run and review. Passes finish sooner when more cases run in parallel, with the rate limit as the ceiling. First confirm that the runner's retries back off with jitter. Once they do, raise the runner's concurrency as far as the rate limit allows.